The iOS Reference Map in the Zoom plugin, a partner-built Claude plugin in anthropics/knowledge-work-plugins, lists seven key entry pages for the API reference of the Zoom Meeting SDK for iOS:

- `annotated.md`
- `classes.md`
- `files.md`
- `hierarchy.md`
- `functions*`
- `globals*`
- `pages.md`

Five entries are full file names ending in `.md`, while `functions*` and `globals*` are written with a trailing asterisk.